While reading the install log for a museum audio-guide generator, a developer spots a package called `httpx2` arriving alongside the Claude client and wonders whether there is a whole new networking library to learn.

There is nothing new to learn. `httpx2` is the HTTP layer of the `anthropic` Python SDK 1.x, which moved to it from `httpx`. It is the maintained fork of `httpx` and is API-compatible: the classes are the same and they behave the same way. Someone who knows `httpx.Timeout` or `httpx.HTTPTransport` already knows the `httpx2` versions.

It is still a separate package, so objects handed to the SDK must be created from it:

```python
import httpx2
from anthropic import Anthropic

client = Anthropic(timeout=httpx2.Timeout(60.0, connect=5.0))
```

The package installs transitively with `anthropic` 1.x.